**Having Claude for Desktop launch a Node-based MCP server**

For Claude for Desktop to start a Node-based Model Context Protocol (MCP) server itself, it needs a name for the server, the program to run, and the absolute path to pass to that program. For the TypeScript weather server, those are "weather", `node`, and the location of `build/index.js`. They become the entry's key, its `command` and its `args` inside `mcpServers` in `claude_desktop_config.json`. This is the Windows version:

```json
{
  "mcpServers": {
    "weather": {
      "command": "node",
      "args": [
        "C:\\ABSOLUTE\\PATH\\TO\\PARENT\\FOLDER\\weather\\build\\index.js"
      ]
    }
  }
}
```